**Can failure analysis happen while the next eval is still going?**

*I assumed `/claude-api hillclimb` gives the eval its own agent and the analysis another, and that they take turns.*

They can overlap, but only one of them is an agent. The runner, meaning the command that executes your eval, is started directly from the main session as a `Bash` call with `run_in_background: true`. It is never wrapped in an `Agent` subagent. While that command works, the main session may spawn the analyzer subagent when that is useful, and the loop uses no other subagent. The overlap applies wherever the runner is backgrounded: interactive sessions and SDK sessions that stay open. A one-shot `-p` run keeps the eval in the foreground.